**Seeing which engineers ship commits with Claude Code**

*Engineering manager here. Our org runs on the Claude Platform, and I'd like a per-developer picture of Claude Code output, ideally with a rough idea of cost for each model. Does an API exist for that?*

Yes, the Claude Code Analytics API covers this. It is part of Anthropic's Admin API and serves organizations that use the Claude Platform. It reports productivity metrics per user and per day:

- sessions
- lines of code
- commits
- pull requests
- tool acceptance
- estimated cost by model

Keep two properties in mind when you build the report. The metrics are daily, so a day per user is the unit you work with. The cost figure broken out by model is an estimate. Requests authenticate with a Console Admin API key.